Before embedding a Zoom meeting in a web page, a developer signs in to the Zoom Marketplace (marketplace.zoom.us) to get Meeting SDK credentials and needs an SDK Key and Secret in hand. A modern browser is also needed: Chrome, Firefox, Safari or Edge. The Zoom plugin for Claude lists these items in its web reference as the prerequisites for the Zoom Meeting SDK for Web.